**The allow form of `PermissionResult` (TypeScript Agent SDK)**

The allow form of `PermissionResult` is what a `canUseTool` permission callback returns to approve a tool call in the TypeScript Agent SDK. Its only required field is `behavior: "allow"`. Four more fields are optional: `updatedInput`, `updatedPermissions`, `toolUseID` and `decisionClassification`. The `updatedPermissions` array may hold at most 4,096 items, counting updates, rules and directories together.

```typescript
{
  behavior: "allow";
  updatedInput?: Record<string, unknown>;
  updatedPermissions?: PermissionUpdate[];
  toolUseID?: string;
  decisionClassification?: PermissionDecisionClassification;
}
```